# Why Anthropic refuses an EFS change to a workspace

A platform that offers Enterprise Frontier Safeguards (EFS) to its customers on Claude Platform changes several workspace settings along the way. It turns on EFS, turns off Anthropic Human Review, and attaches a storage bucket or an encryption key. Anthropic refuses these changes in three situations, and each has its own remedy.

The first is a dependency on the Compliance API. While that API is off, Anthropic accepts neither a request to turn on EFS nor a request to turn off Human Review. Turning on the Compliance API clears this refusal.

The second concerns which workspace is being changed. On the Default Workspace, EFS can't be turned on and Human Review can't be turned off. The remedy is to make the change on some other workspace.

The third involves the state of Human Review. A bucket or key can't be attached while Human Review is still on. The fix goes through the Admin API: a single request that sets both storage fields attaches the bucket and turns off Human Review together. Because that request turns off Human Review, the first two conditions matter for it as well. The Compliance API has to be on, and the workspace has to be one other than the Default Workspace.

A related obstacle appears in the Claude Console when a workspace is meant for one customer only. The checkbox **Use this workspace exclusively for one of your customers** needs at least one user profile, so the customer's user profile has to exist first. When the Console doesn't show **Add user profile**, the profile is created with the API instead. If the checkbox remains missing after that, the platform's Anthropic account team is the next stop.